The README of clinical-note-extract, a skill in Anthropic's experimental Claude for Healthcare plugin, locates the value of the skill's rules in two places. One is assertion-axis normalization, putting each finding on the ConText axes of presence, temporality and experiencer. The other is procedural enforcement: one-note refusal, span citations and parametric-leak suppression (not emitting facts the note doesn't state). According to the README, cTAKES, MedSpaCy, Comprehend Medical and Google Healthcare NLP all emit the ConText three-axis model, so the skill's output joins with theirs.